**An AI model wrote up a vulnerability for me and it sounds convincing. Is there a quick way to tell whether I understand it well enough to send it to the project?**

Anthropic suggests a simple self-check in its article "Preparing your security program for AI-accelerated offense": before sending the report, close the editor and explain the bug from memory. If you can't describe what goes wrong without referring back to the model's output, then by Anthropic's standard you do not understand the bug well enough to report it. The test fits Anthropic's broader rule that a vulnerability report should be sent only when a human has verified it and is willing to put their name on it.